**I've got an environment ID and I'm calling `client.beta.sessions.create` in Ruby for Claude Managed Agents. It takes an `agent` value. What am I supposed to hand it?**

A reference to an agent that you have already made. A session can't start without an existing agent, so `client.beta.agents.create()` always comes first. Once that call has returned an `agent` object, the Anthropic Ruby SDK accepts either of two forms, the bare ID or a typed hash that also carries the version:

```ruby
# Bare ID
client.beta.sessions.create(agent: agent.id, environment_id: environment.id)

# Typed hash
client.beta.sessions.create(
  agent: {type: "agent", id: agent.id, version: agent.version},
  environment_id: environment.id
)
```

Agents are persistent, so store the ID and reuse it for later sessions. In production, the create call belongs in setup and stays out of the request path.